# Sequencing a rebuild when the lost CA came from setup

Consider a Claude Enterprise MCP tunnel on a single Docker Compose host. Its certificate authority (CA) was created by the setup component, all of `data/` is gone, and no current backup exists. The rebuild has five steps in a fixed order. For a research preview tunnel, they apply only on release 3.0.0 or later.

First comes an empty directory, created from the deployment directory:

```bash
sudo install -d -m 0700 -o 65532 -g 65532 data
```

Second, the connect token is stored again, while the stack stays stopped.

The third step puts certificates back. A tunnel with your own CA would have that CA copied in on the first host, and one with your own server certificate would have it copied in on any host. A CA that setup created calls for running setup with a new token on the first host. The setup token is pasted at a prompt and reaches the container as `API_TOKEN`:

```bash
(
  printf 'Setup token: '; read -rs API_TOKEN; echo
  export API_TOKEN
  docker compose run --rm -T -e API_TOKEN setup </dev/null
)
```

Setup writes its CA and the proxy's server certificate to `data/`, keeping any CA it finds there, and the log closes with `init completed successfully`.

A passing run leaves work to do: any install or procedure that setup interrupted must be finished, and when nothing was interrupted, the check is whether to switch to a CA that setup added. Here the rebuild continues. Step four creates both containers again, unless switching to a CA that setup added already did so. Step five applies only if the connect token is new, in which case an Owner revokes the old one.